A teaching assistant, Yuki, is preparing a class demo that prints Claude's reasoning before it picks a tool. The reply contains a block for the reasoning, but the text inside is blank, and she suspects her printing code.

Her code is fine. With extended thinking on Claude Sonnet 5.5 in the Claude API, the `display` field of the `thinking` parameter defaults to `"omitted"`, which returns thinking blocks with empty text. Setting it to `"summarized"` returns a readable summary of the reasoning. In the Python SDK she passes:

```python
thinking={"type": "adaptive", "display": "summarized"},
```

and prints the result:

```python
for block in response.content:
    if block.type == "thinking":
        print(block.thinking)
```

What appears is a summary rather than the full reasoning. Because thinking is adaptive, Claude Sonnet 5.5 may skip it on easy requests at lower effort; `output_config={"effort": "xhigh"}` made the Claude Cookbook's small examples produce thinking blocks reliably.